**Why a supported MCP version is not enough to judge an SDK**

An SDK can claim support for a Model Context Protocol (MCP) version while missing part of it, OAuth for example. The version number also reveals nothing about whether the SDK is ready for production, how committed the maintainers are, how quickly issues get a response, when security patches arrive, or how dependencies are updated. Because of these omissions, SEP-1730 (SDKs Tiering System, created 2025-10-29) declined to describe SDKs only by their newest supported protocol version, an option it named Latest Version Listing Only, and defined three tiers instead.